The Final Summary is the completion message that closes the full workflow of the clinical-trial-protocol-skill in anthropics/life-sciences. It gives the intervention's name, type (device or drug) and indication, then the protocol details: design, sample size, endpoints and duration. It lists all completed steps, the location of the final protocol file and the waypoint files (the skill's saved working files) for reference. It also carries disclaimers that an FDA Pre-Sub (Pre-Submission meeting), biostatistician review and IRB approval are required.